**Worked example: investigating one Sentry issue**

Suppose Claude has the numeric ID of an issue in the organization whose slug is `acme`. The calls below come from `sentry/skills/sentry-api/references/api.md`, the endpoint reference of the `sentry-api` skill in Anthropic's claude-tag-plugins repository. Each goes to `${SENTRY_URL}/api/0/` and carries `Authorization: Bearer ${SENTRY_TOKEN}`. Sentry's own API docs are at `https://docs.sentry.io/api/`.

The identifiers differ by kind: organizations and projects appear as string slugs, issues as numeric IDs, and events as 32-hex-character IDs. The paths here keep their trailing slash, which most endpoints accept and a few require.

```
GET /api/0/organizations/acme/issues/{issue_id}/
GET /api/0/organizations/acme/issues/{issue_id}/events/latest/
GET /api/0/organizations/acme/issues/{issue_id}/events/?full=true
GET /api/0/organizations/acme/issues/{issue_id}/tags/
```

The first call returns the issue, including `firstRelease`, `lastRelease`, `activity`, `userReportCount` and `stats` series for 24h and 30d. A DELETE on that same path would remove the issue asynchronously.

The second fetches a single event, and `oldest/` or `recommended/` can replace `latest/`. The third lists the issue's events with stack traces included. That list also takes `query`, `environment`, `statsPeriod`, `cursor`, `per_page` and `sample=true`, which gives pseudo-random order.

The fourth returns tag keys with counts. From there, `tags/{key}/` shows the top values for one tag and `tags/{key}/values/` pages through all of them. If the issue needs un-merging, `hashes/` supplies its grouping hashes.

To record the findings, Claude can POST a note to `comments/` under the issue path. Because this request has a body, it also needs `Content-Type: application/json`:

```json
{"text": "..."}
```

A GET on `comments/` reads the existing notes.